The `input` argument passed to a tool's code has a different shape in each Claude API SDK that runs tools through the tool runner, the beta helper that executes Claude's tool calls. Java passes an instance of the tool's input class, so fields are typed and read as `input.a`. PHP passes an associative array, read as `$input['a']`. Ruby passes an object with field accessors, read as `input.a`.

```java
input -> BetaToolResultBlockParam.Content.ofString(String.valueOf(input.a + input.b))
```

```php
run: fn (array $input): string => (string) ($input['a'] + $input['b']),
```

```ruby
def call(input)
  (input.a + input.b).to_s
end
```